# Four monitoring beliefs that fail on a self-hosted Claude Managed Agents server

Monitoring habits formed on hosted Claude Managed Agents can give wrong answers once the application talks to a self-hosted server. Each belief below is followed by the actual behavior.

**"A webhook will tell us when a session changes."** No webhook notification is ever sent by a self-hosted server, so a handler waiting for one stays idle. Subscribe to the session's event stream to follow progress, and let workers poll for their work.

**"An empty `rescheduling` filter proves that nothing is retrying."** The filter is always empty, because the server never assigns that status. A session that is retrying keeps the status `running`. The evidence of a retry is a `session.error` event with a `retry_status` of type `retrying`. Java and PHP name the field `retryStatus`, and C# and Go name it `RetryStatus`.

**"Session status is always a string."** A self-hosted server allows an agent to be paused, and for the length of the pause its open sessions report `status` (`Status` in C# and Go) as an object. A Python check on the value has to branch on its type:

```python
def describe(status):
    if isinstance(status, str):
        return status
    return "agent paused"
```

A paused agent also blocks input: new sessions, messages, and tool confirmations are answered with a `400` error.

**"Operators can inspect sessions and agents in the Claude Console."** Resources that live on the self-hosted server are absent from the Claude Console. The server has its own console, and dashboards or alerts should send operators there.